# Decision guide: Claude Fable 5.2 or Claude Mythos 5.2?

The two models have the same capabilities. Access and platform decide which one you can call.

**1. Is your organization verified?**
Claude Mythos 5.2 is restricted to organizations verified through one of Anthropic's verification programs, for example the Cyber Verification Program. If yours isn't, apply to the program that covers your use case or contact your account team. Claude Fable 5.2 is open to all customers on the Claude API.

**2. Which platform do you use?**

| Platform | Claude Fable 5.2 | Claude Mythos 5.2 |
| --- | --- | --- |
| Claude API | `claude-fable-5-2` | `claude-mythos-5-2` |
| Claude Platform on AWS | `claude-fable-5-2` | Not among its listed platforms |
| Amazon Bedrock | Available by inference profile ID | Available by inference profile ID |
| Claude Models on Google Cloud (Anthropic managed) | `claude-fable-5-2` | `claude-mythos-5-2` |
| Claude Models on Google Cloud (Google managed) | `claude-fable-5-2` | `claude-mythos-5-2` |
| Claude in Microsoft Foundry | `claude-fable-5-2` | `claude-mythos-5-2` |

On Claude in Microsoft Foundry, both models run on Anthropic infrastructure. Claude Platform on AWS and Amazon Bedrock are separate entries, and the two models' platform lists differ only in the first of them.

**3. Is your organization on legacy zero data retention?**
Picking one model over the other changes nothing here. Both are Covered Models and require 30-day data retention. Neither is available under legacy zero data retention (Legacy ZDR) unless Anthropic expressly authorizes it.